**What's the startup order for a live custom tool client?**

*Sketching the entry point for a Claude Managed Agents client in TypeScript. I have a session, a prompt and a basic `for await` loop. What gets called first?*

Open the event stream, wait for it, and send the prompt afterwards:

```typescript
const stream = await client.beta.sessions.events.stream(session.id);
await client.beta.sessions.events.send(session.id, {
  events: [{ type: "user.message", content: [{ type: "text", text: "Run the tests." }] }],
});
```

The `user.message` goes out only once the stream is live. After that, iterate `stream` and handle each `agent.custom_tool_use` event, which is the agent's request for your client to run a custom tool.

The Managed Agents reference custom tool loop, meant for production clients, follows a different order: you send the `user.message` before starting it, and it reads the session's history on startup.